**From a tool's short name to its name on Amazon Bedrock**

A tool that its author calls `search_tickets` goes by a longer name once an agent reaches it through Claude Managed Agents (beta) on Amazon Bedrock. MCP tools arrive there by way of an AgentCore Gateway, and the gateway sets their names. It writes the name of the target that provides the tool, then three underscores, then the tool's name. With a target called `tickets`, the result is `tickets___search_tickets`, an instance of the pattern `<target>___<tool>`.